Most requests to a university library's literature-review tool split into three or four sub-questions, but now and then a student asks for a survey covering sixty papers. The developer's agent on Claude Managed Agents (beta) already delegates to copies of itself through a `{"type": "self"}` roster entry, and she wonders how to prepare it for the large jobs.

Dynamic workflows cover that case, since a workflow run handles work with many pieces better than a roster of subagents does. In the basic self-roster setup they stay on, with `"workflows": {"type": "enabled"}` in the agent's `multiagent` block. Because they are on, the agent's `system` prompt should also state when to start a run. A line such as this one serves: "When a request needs dozens of sources read, start a workflow run that reads them in parallel and combines the findings."